While reconstructing a busy month, a wedding photographer remembers paying for a lens but can't recall whether it came from her cash account, her card, or a plan to pay later. She wants to know if Claude could look at activity in each kind of account.

The OnePay integration for Claude has a transaction tool, a named function in its marketplace tool list, for each of the five OnePay account types that the listing mentions:

```
get_banking_transactions
get_credit_card_transactions
get_pay_later_transactions
get_invest_transactions
get_crypto_transactions
```

These names match Banking, Credit Card, Pay Later, Invest, and Crypto. The first three correspond to the places her lens payment might be. OnePay's listing says users can drill into transactions by date, merchant, or category, so after connecting through "Add to Claude" she can ask about the camera shop by name.